**Compounds, targets and trials through MCP servers**

Drug target discovery and prioritization is handled by an OpenTargets MCP server with the placeholder `~~drug targets`. For bioactive drug-like compounds there is a deepsense.ai database tagged `~~chemical database`, and the NIH/NLM clinical trial registry is also offered via deepsense.ai, tagged `~~clinical trials`. These placeholders name tool categories, and the three servers are part of the Bio-Research plugin in Anthropic's anthropics/knowledge-work-plugins repository.